**`workflow_run.status_idle` as a run's first status event**

`workflow_run.status_idle` can be the first status event that a dynamic workflow run in Claude Managed Agents (beta) receives. This might happen when a model request already in flight starts the run while the session is paused at its budget; no `status_running` precedes the idle in that case. The event can also recur for one run, since a run may pause and resume several times, with `status_running` and `workflow_run.status_idle` taking turns.